**Access request review: a key for the Security posture weekly report**

*Request.* An analyst asks for a Compliance Access Key with `read:org_audit` to build a weekly count of passed and failed controls from Security posture, the claude.ai page that compares an organization's Claude settings with Anthropic's recommended security controls.

*What the report needs.* Counts come from the Compliance API's results endpoint, and `read:compliance_org_data` is enough to call it.

*What the requested scope would also open.* `read:org_audit` alone covers two further things:

1. **Activity Feed activities**, otherwise read with `read:compliance_activities`. When a person attests (records a statement on how the organization stands on a control), the activity holds their user ID, the email address they had at that moment, and the IP address and user agent of the request. A key that covers the organization keeps reading these values after the person has left or their account has been deleted.
2. **The endpoint's `attested_by` field**, otherwise read only with `read:compliance_org_data` and `read:compliance_user_data` together. Where the endpoint returns it, it gives the attester's user ID. It is not limited to new attestations: ones made before the analyst had access are included.

All of these values are personal data.

*Decision.* Issue the key with `read:compliance_org_data` only, since a count of results uses no attester identity.

*If the report later needs names.* Add `read:compliance_user_data` for `attested_by`, or `read:compliance_activities` for the activities. In either case, the people who attest must be told before collection begins. Whatever the report stores will still exist after those people are no longer members of the organization.